**Family trees of every size**

Most people who use a certain genealogy app upload a few generations of relatives and ask Claude for a narrative. Now and then a hobbyist uploads decades of research, the whole export goes into the prompt, and the developer learns about it from the bill.

The Claude API's token-counting endpoint works as an ingestion gate for input whose size the application does not control. The order matters: count first, then decide.

1. Count the tokens of the uploaded content with the token-counting endpoint.
2. If the count is within the limit the app has chosen, send the request.
3. If it is oversize, truncate it, summarize it, or route it to the Files API.

With the gate in place, an enormous upload is identified and handled before it is sent to the model as input.